The use-case-triage skill, in the ai-governance-legal plugin of Anthropic's claude-for-legal repository, states its purpose as stopping the conversation that happens in a hallway and starts as "can we just use AI for this?" It aims to give a fast, calibrated answer drawn from the team's registry of AI use cases. Where that answer is conditional, the skill sets out to make the conditions concrete and the next step obvious.